Before automating anything, Ifeoma wants to enroll one pilot customer of her grant-writing assistant from her laptop and then send a test prompt through the workspace meant for that customer's traffic.

On her own machine, the Claude Platform credential for Enterprise Frontier Safeguards (EFS) onboarding calls (the user profile and eligibility list calls) is CLI sign-in. Those calls work with a sign-in for any workspace in the organization that carries her customers' traffic.

Her test prompt is a Messages API request, so it goes through the workspace that the credential acts on. She signs in under a CLI profile for that workspace, activates the profile, and confirms the result:

```bash
ant profile activate <profile>
ant auth status
```

The confirmation is worth running, as a request through the wrong workspace can succeed without EFS.